An `error` event in a Claude Messages API stream is delivered differently to the two kinds of integration. A direct HTTP client reads it among the other server-sent events, in this form:

```sse
event: error
data: {"type": "error", "error": {"type": "overloaded_error", "message": "Overloaded"}}
```

An application built on an Anthropic SDK never receives that event. The SDK ends the stream, and whatever code is reading the stream gets an error instead. A branch that looks for an event of type `error` therefore belongs in a raw HTTP parser and has nothing to match in SDK code.